**How does the Claude Console build the URL on the "Resolves to" line for a tunneled MCP server?**

It joins three pieces. On the MCP server card in the Create session dialog box for Claude Managed Agents, **Subdomain** is the subdomain that your proxy's `routes` map sends to the MCP server, and **Path** is the path that the server expects. The Console places both under the tunnel's assigned domain. Entering `wiki` as the subdomain and `mcp` as the path gives:

```
https://wiki.abcd1234.tunnel.anthropic.com/mcp
```

Check that line before continuing, since a vault credential and the environment's **Allowed hosts** entry can depend on it. MCP tunnels are a research preview feature of Claude Platform.